**If my notes are missing a number, will Claude Slides just make one up to fill the slide?**

Claude is designed not to. When a fact or figure isn't in the material you supplied, it should either ask you for it or put a visible placeholder on the slide and point it out in its reply. That design doesn't remove your job as reviewer, though. Always go through the deck yourself, pay attention to any spot where Claude made an assumption, and compare the figures with your source material before you present. Fill in or resolve every placeholder as part of that check.